The 4D Framework is a set of four interconnected competencies for working with AI: Delegation, Description, Discernment and Diligence. In Claude Academy's "AI Fluency for builders" course, which is aimed at product people, designers and makers, the framework anchors every lesson. The first lesson previews it in a short introductory video, and the second lesson introduces it as the structure that shapes each AI collaboration in the course.